**Q: I'm putting together a little inventory of our Anthropic MCP tunnels in Terraform. How would I see when one was made, whether it's been archived, and what it's called?**

Three read-only attributes of the `anthropic_beta_tunnel` data source in the Anthropic Terraform provider (`anthropics/anthropic`) cover that. The `created_at` attribute is an RFC 3339 datetime string for when the tunnel was created. The `archived_at` attribute uses the same format for when it was archived, and it is null if the tunnel is not archived. The `display_name` attribute is a human-readable name of 1-255 characters, and it is null if unset, so allow for nulls in both of those.

```hcl
data "anthropic_beta_tunnel" "example" {
  tunnel_id = "tnl_..."
}

output "archived_at" {
  value = data.anthropic_beta_tunnel.example.archived_at
}
```